Aiko's plugin catalog is hosted on one network, and the server that hands out its access tokens sits behind a different proxy. Her token script works in her own terminal but can't reach the token server when Claude Desktop runs it.

In Claude Desktop on 3P, that script is the plugin marketplace's `credentialHelper`. The app resolves a proxy for the marketplace's host and passes it to the script as `HTTPS_PROXY` and `HTTP_PROXY`, unless the environment that starts Claude Desktop already sets proxy variables. The same variables apply to every host the script calls, so the request for the token goes to the marketplace's proxy as well.

When the server that issues the token needs a different proxy, the fix is to set it inside the script, before the call:

```bash
export HTTPS_PROXY="http://proxy.example.com:8080"
export HTTP_PROXY="http://proxy.example.com:8080"
```